**When Claude Code runs from a configuration backup**

Claude Code can turn to a backup copy of its configuration, and it says so when it does. A successful restore appears as `Restored <path> from <backup>`. If the restore fails, the notice is `Claude Code couldn't restore <path>, so this run uses a backup`, meaning the backup serves for that run. The variable connected with both of these messages is `CLAUDE_CODE_RESTORE_CONFIG_FROM_BACKUP`.